Rosa runs a small pottery studio and has put off making a website for two years, because site builders full of panels and settings wear her out. She would rather explain what she wants in ordinary sentences and have the work follow from that.

The WordPress plugin in the Claude marketplace is meant for this way of working. Its listing, at claude.com/marketplace/plugins/wordpress-com, carries the tagline "Build & publish with WordPress" and says that it lets users build and manage WordPress sites through a conversation. Both verbs matter for Rosa: the conversation covers creating the site and also looking after it later. To get it, she opens the listing and uses the "Add to Claude" link, which opens in a new tab.